**Webhooks for paused Managed Agents sessions**

Webhooks can notify you when a Claude Managed Agents (beta) session pauses for input. One kind of input a session waits for is a decision on a tool call whose `evaluated_permission` is `ask`, which you give by sending a `user.tool_confirmation` event. Subscribe to webhooks to receive that notification of a pause.